**Writing "all" in place of a thinking-turn count**

A request to Claude's beta Messages API that uses thinking-block clearing does not have to name a number of recent assistant turns. In place of a count such as `{"type": "thinking_turns", "value": 2}`, it can say "all", written either as the plain string `"all"` or as the object `{"type": "all"}`. Whichever form is chosen, the value goes in the `keep` field of a `clear_thinking_20251015` entry in `context_management.edits`.

```json
{
  "context_management": {
    "edits": [
      {"type": "clear_thinking_20251015", "keep": {"type": "all"}}
    ]
  }
}
```